The Workspace Billing role lets a Claude Platform member view a workspace's billing information. It has a single origin, which is inheritance from the organization billing role, and members with that organization role receive it automatically in all workspaces. Manual assignment of Workspace Billing is not possible, so it can't be granted directly to a member of a workspace.